`add_data_classification_match` and `remove_data_classification_match` are a pair of tools in Collibra's MCP server, which the Claude marketplace lists as the Collibra plugin. The server connects AI assistants to an organization's enterprise data intelligence platform, and its listing names managing data classifications among the things that it does. The pair differs only in the opening verb, add or remove.